The system prompt of the SMS chatbot in the Claude Cookbook "Tool choice" notebook (published May 15, 2024) accompanies `tool_choice={"type": "any"}`, the Claude API setting that makes Claude call one of its tools. The prompt sets text messaging as the only channel and holds back `get_customer_info`, the customer lookup tool, until a username is known. The Python chatbot runs on `claude-haiku-5-5`; Claude Opus 5.5, Claude Sonnet 5.5, and Claude Fable 5.1 reject the forced setting with a 400.

```python
system_prompt = """
All your communication with a user is done via text message.
Only call tools when you have enough information to accurately call them.
Do not call the get_customer_info tool until a user has provided you with their username. This is important.
If you do not know a user's username, simply ask a user for their username.
"""
```